In a Slack thread about a stubborn billing bug, product manager Talia wants Claude to dig harder than usual. Meanwhile her admin wants Claude to reach only the documentation pages of a vendor's site, not the whole domain.

The Claude Code 2.1.352 changelog listed two Claude Tag additions that answer them. The first is effort control in Slack: mentioning Claude with `!effort` and a level sets how hard it works in that thread. Talia can mention Claude with:

```
!effort xhigh
```

The level applies to the thread where she sets it.

The second addition is for admins. Allowed domains in access bundles now accept path patterns, so an admin can allow only some paths on a domain. Talia's admin can use a path pattern to permit just the documentation pages.